A cloud administrator at a retail chain is connecting staff desktops to Claude through Amazon Bedrock. She needs every copy of the app to send its requests to the same AWS location that her team already works in.

Claude Desktop on 3P has a managed-configuration key for that: `inferenceBedrockRegion`, shown in the app as **AWS region**. It is a string that names the AWS region for the Bedrock runtime endpoint, and it is available since version 1.2581.0. She can set it in an MDM profile, the local configuration file or the Admin Console, or return it from a bootstrap server.

A similarly named key, `inferenceBedrockSsoRegion`, serves a different purpose. That one holds the IAM Identity Center home region used for in-app AWS sign-in, while `inferenceBedrockRegion` concerns the runtime endpoint.